An advertising agency requires an account lead's approval before its agent raises campaign spending. The agent also runs scripts on a machine where an API key is within reach, and the developer wonders whether that matters.

It does. The TypeScript reference custom tool loop for Claude Managed Agents (beta) takes the first processed `user.tool_confirmation` for a call as the decision, whoever sent it:

```typescript
case "user.tool_confirmation":
  if (!states.has(event.tool_use_id)) states.set(event.tool_use_id, event.result);
  break;
```

`states` maps each call ID to its decision. This lets another client or an earlier run of the process approve, and an allow ends a prompt that is still open. It also means that a script able to use an API key, a Claude API access token or a self-hosted worker's cloud credentials can approve its own call.

Keep those credentials out of the script's reach. Where that is impossible, record the account lead's answer before sending it, and run an `ask` call only if that record allows it.